**Keeping the team's shell checks and adding app logic**

Oleg's team has shell scripts that fire during their interactive Claude Code sessions. His new Claude Agent SDK service needs those same scripts, plus a check written in the service's own code. He fears he must pick one approach.

Both are hooks, and the SDK runs its two kinds side by side.

- **Filesystem hooks** are shell commands defined in `settings.json`. They load when `settingSources` includes the relevant source, and they are the same hooks configured for interactive Claude Code sessions.
- **Programmatic hooks** are callback functions passed directly to `query()`. They run in the application's process and can return structured decisions.

Oleg's TypeScript options enable both, where `auditBash` is his callback:

```typescript
const auditBash = async (input: HookInput): Promise<HookJSONOutput> => {
  return {}; // Oleg's check goes here; {} makes no decision
};

const options = {
  settingSources: ["project"], // Loads hooks from .claude/settings.json
  hooks: {
    PreToolUse: [{ matcher: "Bash", hooks: [auditBash] }]
  }
};
```